While porting a brewery's label-copy generator to newer reporting, a developer looks for the text column that used to explain each line of Claude spending. The old script grouped the legacy Admin API `GET /v1/organizations/cost_report` by `description`.

That grouping doesn't exist on `GET /v1/organizations/analytics/cost`, the cost endpoint of the beta Usage and Cost Analytics API. What the newer endpoint offers is a split by `cost_type` and by `token_type`. The developer rebuilds the breakdown from those two and adds `model` as an ordinary dimension.

A request is limited to five `group_by[]` dimensions, and these two splits are outside that count. The report can group by `model`, `workspace_id`, `api_key_id`, `service_tier` and `product` and still split by both. The rows the splits add also don't count toward `limit`.